**How do I decide whether to keep a change while cutting costs on my Claude app?**

Register three adoption gates before round 1 and keep a change only when all three pass. The rule covers any candidate in an eval-driven cost-reduction search, whether it is a prompt edit, an effort cut or a model swap. The quality band gate checks that the held-out score stays within a named band of the incumbent, your current configuration. The cost margin gate checks that the candidate is strictly cheaper beyond a registered margin. The mechanism gate checks that the effect you predicted shows up in the measurements. Two passes out of three is a rejection.